**Q: Quick one: data handling status for Claude's reasoning feature? ZDR, HIPAA, both, neither?**

Both, and each has a caveat. Thinking, the feature that lets Claude work through a problem before answering, is eligible for zero data retention (ZDR), with restrictions that apply to Covered Models. It's also eligible for HIPAA readiness, except for thinking titles, the short status line shown while Claude thinks. Titles aren't HIPAA eligible, and a HIPAA-enabled organization that sends the `thinking-display-titles-2026-12-01` beta header receives a 400 error.

The applicable endpoint for this eligibility is `/v1/messages` with `thinking`, meaning a Messages API call that uses the feature.